Designing the database for a songwriting collaborator app, a developer stares at the `signature` attached to each `thinking` block, the reasoning that the Claude API returns with a turn. Users like to reword old lyrics in the chat and to move between Claude Opus 5 and Claude Fable 5.1, and he wants to know which of those actions the value has any bearing on.

Both of them. The `signature` records three things: the conversation record, the previous thinking block, and the model that produced this block. When the app replays a block, the API first runs the model check (does the model now reading accept blocks from the producing model?) and afterwards the prefix check (is the conversation before the block unchanged?). Switching models falls under the first check, and rewording an old message under the second. The request's `model` field is outside the conversation record.